**Question (mistaken):** Late results come from jobs that my own app launched, so I treat them as safe and only distrust instant lookups. Reasonable? Async tools, Claude Messages API.

**Answer:** Not quite: treat all tool output as untrusted. With async tools, you first answer a slow call with `status: "running"` and send a late result afterward. The rule covers first results, late results, and the output of every other tool while a call is running. A job that you launched can still return outside text, such as a build log.

Placement matters as well. Keep tool output inside `tool_result` blocks rather than in `system` prompts or plain user `text` blocks. Handling output this way lowers the prompt injection risk, though it doesn't remove it.